A voice assistant for a warehouse reads progress aloud while an agent audits hundreds of inventory records. It should say which stage has just begun, yet the stage-start notice holds nothing speakable.

That notice is `workflow_run.phase_started`, sent during a dynamic workflow run in Claude Managed Agents (beta). It has no name field, only `workflow_run_id` and `workflow_run_phase_id`. The names arrived earlier: `workflow_run.created` includes `phases`, the workflow's declared phases, each with an `id`, a `name` and a `description`. Save that list per run and look the ID up in it. Today the ID always matches an entry in `phases`, but code should fall back to the ID itself when nothing matches.

In Python, on parsed payloads:

```python
names = {}

def on_created(event):
    names[event["workflow_run_id"]] = {p["id"]: p["name"] for p in event["phases"]}

def on_phase_started(event):
    phase_id = event["workflow_run_phase_id"]
    return names.get(event["workflow_run_id"], {}).get(phase_id, phase_id)
```